The Early Reachability Audit in the Claude Security plugin is done only when its closing conditions are met. The pin from the starting instructions must be recorded with the results. `findings/`, `inventory.md` and `handoff.md` must be written on local disk only, in the layout that `SKILL.md` gives, and the report must be given as the final message. The checklist also requires that no network access occurred and that nothing was published, reported or sent to anyone on the user's behalf.